An app placed on the Claude desktop app's denied apps list is refused when Claude Code 2.1.339 tries to work with it on a Mac. A Mac running anything older than macOS 14 falls below the requirement that the same release set. Both limits apply to one Claude Code feature on macOS, which is called computer use.